Mateo lives in his terminal and had put off trying Claude Code's remote sessions, because the first step was to open a browser and configure a cloud workspace there. A contractor on his team, meanwhile, signed in through a setup that could not reach Claude Code on the web.

Claude Code 2.1.101 (April 10, 2026) made a change for each of them. `/ultraplan` and other remote-session features began to auto-create a default cloud environment instead of requiring web setup first. Mateo could type `/ultraplan` and skip the browser step.

For the contractor, the release improved plan mode. The "Refine with Ultraplan" option was hidden when the user's org or auth setup could not reach Claude Code on the web. Its absence from the contractor's plan mode was therefore expected on that version.